A `UserProfile` object in the Claude API is a record of an entity that a platform serves through the API. The entity can be an end-user of the platform's product, or it can be a company that the platform resells Claude access to. The Get User Profile endpoint, `GET /v1/user_profiles/{user_profile_id}`, returns this object for the profile whose ID (`uprof_...`) appears in the path.